The latency table in the Zoom plugin's AI Integration guide, from Anthropic's knowledge-work-plugins repository, gives live captions a target under 500ms and recommends streaming speech-to-text (STT), naming Deepgram and AssemblyAI as examples. For sentiment analysis of Zoom meetings, the table sets a looser target of under 2 seconds and recommends batching every 10-15 seconds.